# Glossary: terms in a browser use toolset declaration

The browser use tool lets Claude navigate, read and act on webpages in a browser that the developer's application runs. It is declared in the `tools` array of a Messages API request and isn't currently available in Claude Managed Agents.

**Toolset entry.** The object whose `type` is `browser_toolset_20260801`. A request can hold only one, and no other entry in `tools` can be named `browser`. Beyond `type`, the entry accepts `configs`, `cache_control` and `allowed_callers`. The rules those three fields have in common with the computer use toolset are the general rules for client toolsets.

**Member.** One tool inside the toolset, such as `navigate` or `screenshot`.

**`toolset_name`.** The field on a `tool_use` block that tells Claude's calls apart. Because of it, a custom tool or a computer toolset member may also be called `screenshot`.

**`configs`.** An object whose keys are member names. It needs only the members being changed, since an omitted member retains its defaults.

**`enabled`.** A per-member field in `configs` that decides whether Claude is offered the member. It defaults to `true`, apart from `javascript_exec`, `file_upload`, `read_console` and `read_network`, which default to `false`.

**`defer_loading`.** The other per-member field, `false` by default. It controls whether the toolset's definition is deferred for tool search and must resolve to the same value on every enabled member.

**Tab management members.** `new_tab` opens a tab and activates it, and `list_tabs` reports which tabs are open; neither has any input. `switch_tab` activates a tab and `close_tab` closes one; each requires `tab_id`.

**`browser_state` block.** The content block in which the application reports its open tabs. When one of the four tab management calls succeeds, the result is exactly one such block, with no text and no image.